**Showing progress while the agent works**

*Building a chat UI on the Claude Agent SDK. How do I show what the agent is doing as it happens?*

Enable streaming. It is the Claude Agent SDK feature to use for an interactive UI, because it lets you display live text and tool calls while the agent loop is running.

The agent loop is the cycle in which Claude evaluates the prompt, requests tools, receives their results, and repeats until it produces a response with no tool calls. A complex job such as "refactor the auth module and update the tests" can chain dozens of tool calls across many turns. With streaming on, your interface can show that text and those tool calls as the loop goes.